**The network dropped mid-run and `axt-verify` returned 3. Should I restore yesterday's state file before trying again?**

There is no need; just run it again. Exit status `3` from the verifier for the Access Transparency transparency log (beta) means the run could not complete, and `run` saves what it had already verified to the state file. Network errors, rate limiting and server errors lead here when they outlast the retries. An unexpected response does too, and so does a state or `--save` file that could not be written, so check that those paths are writable if reruns end the same way. Once a run has succeeded for your organization, a status `3` that persists should be escalated.